Marisa runs infrastructure for a small publishing company, and she wants her Terraform configuration to read the list of Workspaces in her Anthropic organization instead of keeping a hand-typed copy. The Anthropic Terraform provider has a data source for this, named `anthropic_workspaces`. The provider is in public beta, so breaking changes may require updates to her configuration, and its only official source address is `anthropics/anthropic`.

The data source returns its results in `items`, a read-only attribute list with one entry per Workspace. Its five arguments are `ids`, `include_archived`, `include_default`, `max_items` and `user_profile_ids`, and every one is optional, so an empty block is valid:

```hcl
data "anthropic_workspaces" "all" {}

output "workspaces" {
  value = data.anthropic_workspaces.all.items
}
```

Marisa adds arguments only when she needs to change which Workspaces come back.